`skillOverrides` is a Claude Code setting whose entries can turn off `/ship` or `/steward`, the commands that open a pull request and watch an already open one. When an entry does so, Claude Code prints `Skill "ship-local" is disabled via skillOverrides`, or the same message for `steward`. Remove the command's entry from your settings to fix it. An entry that sits in managed settings is one to ask your administrator to change.